**Why does the Config tab in `/sandbox` complain about my Edit rules? I'm running Claude Code under WSL2.**

Claude Code feeds your `Edit` permission rules into the sandbox's write lists, and on Linux and WSL2 any wildcard other than a trailing `/**` doesn't work for sandboxed commands. The **Config** tab of `/sandbox` flags `Edit` rules that contain one of those other wildcards.

To fix it, list the paths directly in the sandbox settings. Take each path the rule was meant to cover, or the directory holding those paths, and add it to `sandbox.filesystem.allowWrite` when the rule is an allow rule, or to `sandbox.filesystem.denyWrite` when it is a deny rule.